HTTP separates `Cache-Control: public` from `Cache-Control: private`, and the Model Context Protocol (MCP) makes an analogous distinction for tool listings. When a server on the 2026-07-28 schema answers `tools/list`, it states the intended scope of the cached response by choosing the string `"public"` or the string `"private"`. That choice is written in the `cacheScope` field of `ListToolsResult`, for example:

```json
"cacheScope": "public"
```